The `type` field of an activity in the Compliance API Activity Feed identifies what kind of event it is, for example `org_security_control_attestation_updated` for Security posture. A handler, meaning the code that processes each element of the response's `data` array, should pass an activity through when its `type` is not one it recognizes. Field values get the same treatment: a Security posture activity carries `control`, `action` and `status`, and a value in those fields that the handler does not know should also pass through.